Someone has to enforce which agent actions are allowed, which need a person's sign-off and how each one appears on screen. Claude is not in a position to do so unaided, since an application's security boundary, approval policy and UX surface are unknown to it; on the Claude API it emits tool calls. Enforcement falls to the developer-written code that handles those calls, known as the harness. How much that code can gate, approve or render depends on the shape in which the calls arrive.